For a week, a marketing coordinator has been rewording his request to Claude for product descriptions. Each version reads differently, and he cannot say which is better.

He has started prompt improvement without its prerequisites. A reference answer in the evaluation set of the Claude Cookbook guide "Retrieval augmented generation" (July 2024) lists three things to have in place first:

1. Clear success criteria
2. Ways to empirically test against those criteria
3. A first draft prompt to improve

The coordinator has the third item only. He should write down what a good description must do, such as naming the material and fitting a length limit. Next he needs a repeatable test, for example running each prompt version on the same products and checking the results against those criteria. With those in place, he can tell whether a rewording of the draft helped.